**What a flagged message read gives you**

Reading a Safety Case's flagged message through Anthropic's beta Safety Cases API returns IDs (`item_id`, `organization_id`, `workspace_id`, `user_profile_id`), times (`created_at`, `content_expires_at`), the recorded sender (`actor`), and a `read_reason`. The message sits in `details`, which has type `message` and carries `message_id`, `model`, `content`, and `content_unavailable_reason`. This shortened response shows a few of the fields:

```json
{
  "type": "compliance_review_item",
  "item_id": "msg_01XFDUDYJgAACzvnptvVoYEL",
  "user_profile_id": null,
  "read_reason": { "type": "safeguards_review" }
}
```

The object's `type` is `compliance_review_item`.